Margit maintains desktop software for a language school and is embedding Zoom meetings in it. Her headers are found and her code compiles, yet the build ends with the error unresolved external symbol "InitSDK".

For a Zoom Meeting SDK project on Windows, this means that `sdk.lib` is not linked. The Zoom plugin's Windows reference, in Anthropic's knowledge-work-plugins repository, fixes it with two Visual Studio linker settings, one telling the linker where to look and the other what to link. Under the linker's General page, she adds this path to Additional Library Directories:

```
$(SolutionDir)SDK\$(PlatformTarget)\lib
```

Under the linker's Input page, she adds the library name to Additional Dependencies:

```
sdk.lib
```

The reference lists both steps for this error, so Margit makes the two changes together and rebuilds.